**Q: We ran `/code-modernization:modernize-brief`, got a summary, and then everything just stopped. Nobody on our side raised any concerns, so why didn't Claude keep going?**

That pause is deliberate. The `modernize-brief` command in Anthropic's code-modernization plugin for Claude Code tells Claude to present a summary of the Modernization Brief, the phased plan it has just written, and then stop. The instruction reads "stop: write nothing further until the user explicitly approves", and Claude is told to use plan mode if the session supports it. The command calls this the human control point, and it states that "no objection" is not approval. Raising no concerns therefore doesn't count, and work continues only after the user gives explicit approval.